**How to Send Bills and Reminders with Invoices & Payments for GoHighLevel**

Invoices & Payments for GoHighLevel, a MakeBox plugin in the Claude plugin marketplace, lets you send invoices and payment reminders that you approve first and set up recurring invoices. It also shows who owes you money in GoHighLevel and for how long, checks what was paid, and records cash or bank payments. The steps below cover the sending side, as the listing describes it.

1. **Add the plugin.** The listing has an Add to Claude link. The plugin includes the Makebox Ghl connector, which connects to mcp.makebox.ai, and a set of skills, which are named tasks.

2. **Ask for a single invoice in plain words.** Say that you want to invoice, bill or charge someone. The send-invoice skill prepares one invoice and presents the customer, lines, total and due date for you to check. After your approval, it is sent from GoHighLevel by email or SMS.

3. **Put repeat billing on a schedule.** For a charge that comes every week, month or year, set-recurring-invoices sets up an invoice that GoHighLevel sends by itself. The same skill lists your existing recurring invoices and stops one, each after approval.

4. **Follow up on late invoices.** The remind-about-invoices skill writes one payment reminder per late invoice, fitted to how late it is and to what that customer already said. Once you approve, the reminder goes out from GoHighLevel by SMS or email.